**Support reply: "I can't predict how big my transcripts are"**

*The question.* A developer feeds meeting transcripts of very different lengths to the Claude Messages API from Python, wants the longest possible write-up each time, and asks whether every input must be measured first.

*The reply.* Exact measurement is not required. Ask for a large output and let the stop reason tell you whether the model's context window ran out:

```python
client = anthropic.Anthropic()

response = client.beta.messages.create(
    model="claude-opus-5-6",
    max_tokens=20000,
    messages=[{"role": "user", "content": transcript}],
)

if response.stop_reason == "model_context_window_exceeded":
    print("Response reached model's context window limit")
```

When that branch runs, Claude stopped at the context window limit before reaching `max_tokens`. You can still use the text, since the response is valid, but treat it as truncated. A stop at your own 20000-token cap would be reported as `max_tokens`, a separate value.

The number 20000 is deliberate. The Anthropic Python SDK requires streaming once `max_tokens` goes above roughly 21k, and this call does not stream, so it stays below that point.

Check which model each environment uses. On Claude 4.5 and later models, the API can return `model_context_window_exceeded` with no beta header. If some environment still calls an earlier model, add the beta header `model-context-window-exceeded-2025-08-26` there to enable the value.

This pattern is for requests that leave Resumable Messages (beta) off. With that feature enabled, one turn can span several requests, and its own steps replace the handling shown here.